**A refused deletion when no one can approve it**

If Claude Code refuses to delete something in a run where no person can respond, look at what the deletion targeted. Removals pointed at the working folder, a top-level folder, the home folder or the root may need a person's approval, and without anyone to give it they don't run. This followed from the November 20, 2026 release, version 2.1.330, which widened the set of `rm` commands that ask first.